Audit visibility into the API calls that agents make against AWS comes from CloudTrail, which logs all of them. When an agent authenticates with the user's existing IAM credentials and executes an AWS API call, that call is recorded in CloudTrail. This logging is part of the AWS MCP Server, the managed server listed in the Claude marketplace as "AWS MCP".